Three situations lead to three different multi-agent designs in Anthropic's "Multi-agent coordination patterns: Five approaches and when to use them." If output is quality-critical and the evaluation criteria are explicit, the post's summary table points to Generator-Verifier. If a task decomposes clearly into bounded subtasks, the table names Orchestrator-Subagent. If the workload is parallel and made of independent subtasks that run for a long time, the listed pattern is Agent Teams.